# What a Zoom App Can Observe: Meeting, User and App Events

An app built with the Zoom Apps SDK learns about its surroundings by subscribing to events. The partner-built Zoom plugin for Claude, in the anthropics/knowledge-work-plugins GitHub repository, documents these events in its zoom-apps-sdk skill and sorts them into groups by what changes.

At the meeting level, `onMeeting` covers the lifecycle. When a meeting begins or finishes, the event arrives with an `action` such as `'started'` or `'ended'`, and other values are possible. Also in the meeting group, `onActiveSpeakerChange` gives the `participantId` and `screenName` when the active speaker changes. Reactions have a group of their own: `onReaction` fires when a participant sends one, supplying `participantId` and `reaction`.

User events concern the current user. A change to that person's role, name, mute status or similar context triggers `onMyUserContextChange`, from which a handler can read `role` and `screenName`. Audio and video status changes trigger `onMyMediaChange`:

```javascript
zoomSdk.addEventListener('onMyMediaChange', (event) => {
  const { audio, video } = event;
  // audio: { muted: true/false }
  // video: { started: true/false }
});
```

App events describe the app itself, and each of the three provides one field. Sharing status changes come through `onShareApp` as `isShared`. Popping out to a separate window, or coming back, is reported by `onAppPopout` as `isPopout`. Finally, `onRunningContextChange` provides `runningContext` when the running context shifts, for example when a meeting starts while the app is in the main client.